**Q: What sort of edge case did Claude actually plan in the Cookbook's synthetic test data example?**

The Claude Cookbook recipe "Generate synthetic test data for your prompt template" (August 2024) shows sample output for a customer support template, from a Python notebook that sets the model to `claude-sonnet-5-5`. In the plan it wrote before generating values, Claude chose a question about returning a product that has an exception in the policy, plus a related follow-up that the documents only partly cover.

The question it generated came from a customer who had worn a pair of Acme Anvil Boots a few times. The generated policy accepted returns within 45 days only for unused items. The customer also asked about return shipping, deductions from the refund, and getting a gift card instead.